**Q: How does Anthropic's Small Business plugin work out when we last had contact with a lead, and can that date be blank?**

The plugin's CRM field mapping in `crm-of-record.md` calls this "last touch" and assigns one field per CRM. HubSpot supplies `notes_last_contacted`, Salesforce supplies `LastActivityDate`, and Zoho CRM supplies `Last_Activity_Time`.

Blanks do occur, and the mapping attaches a warning to two of the fields. Salesforce's `LastActivityDate` is set by completed Tasks and Events, so it is null on a record that nothing was ever logged against. Zoho CRM's `Last_Activity_Time` is populated on Deals but frequently null on Leads.